**Support queue: four tickets from the first week of project tags**

All four tickets concern Usage and Cost Analytics API reports by project and project tag, a beta feature enabled with the header `analytics-usage-cost-2026-08-24`.

**Ticket 1: "Grouping by our new tag gives `400`."**
One likely cause is a tag key that the organization hasn't created. Compare the key in the request with the tag's name on the claude.ai tags page, https://claude.ai/admin-settings/tags. An organization without access to project tags gets the same status code, so check access too.

**Ticket 2: "The request worked until we added more cost codes to the filter."**
The filter had grown to 26 tag values, and more than 20 in total returns `400`. Send fewer values per request. If the error message names a limit on grouping by project or project tag instead, change the grouping to fit the limit that it states.

**Ticket 3: "Our curl call by project fails with the parent organization's key."**
One organization that the call reads has no access to project tags. List the others with `organization_ids[]`, which is curl's spelling of `organization_ids`. The other rules for parent organizations remain in force.

**Ticket 4: "We tagged a project this morning, and its row has a project ID but no value."**
A recent change may not show yet, so look at the report again later. A row with a project ID and no tag value holds usage from a time when the project had no value for that tag. An upgraded project whose tags weren't copied produces this kind of row as well.